A support team supervisor who doesn't write code wants to automate a routine particular to her company, but the engineering team has no time for it. Zendesk's custom agents, which run on Claude, are set up in two steps. First, the Zendesk customer writes the agent's instructions in plain English. Second, the customer connects the agent to Zendesk actions and to outside tools like Jira and Google Drive, which takes a few clicks. According to Anthropic's Zendesk case study, it takes about 30 minutes to set up something that used to take months of engineering work. The supervisor's part would be writing out what the agent should do and choosing the connections it needs.